To have Claude work across all the channels in a social media scheduling account, one connection is enough when that account is in Buffer. The user links it once, and Claude can then reach each channel the account holds. Planning posts, scheduling them and analyzing them are the three jobs Buffer exists to do, and the plugin that brings them to Claude is found in the Claude Marketplace under claude.com/marketplace/plugins/buffer.